**Minimum length of role text in a `converse` call**

One character is the least that Claude's role instructions may contain when they are sent on Amazon Bedrock. A value such as `system=[{"text": ""}]` breaks this requirement, because the text is an empty string. The rule applies to the system prompt passed to the `converse` function. A Python request that needs no role omits `system` altogether, and Claude then responds as its default self:

```python
response = client.converse(modelId=model_id, messages=messages)
```